**Q: Are `input_examples` free, since they're part of the tool definition rather than my messages?**

A: No. In the Claude API, the `input_examples` field, which lists sample inputs that show Claude how to call a tool, adds to prompt tokens. The amount depends on each example's shape. One with a few flat values, such as `{"location": "San Francisco, CA", "unit": "fahrenheit"}`, adds about 100 tokens. One that contains nested objects adds about 200.

Those figures are approximate and apply per example. By that estimate, a tool with three flat examples grows the prompt by roughly 300 tokens, and a tool with three nested examples grows it by roughly 600.